# Decision guide: relabeling or renaming a published plugin in claude-plugins-official

Each plugin in the `claude-plugins-official` marketplace for Claude Code has an entry with a `name` field. That field is an immutable slug, a fixed identifier that must not change once the plugin has been published. Users get plugins by running `/plugin install {plugin-name}@claude-plugins-official` or by browsing `/plugin > Discover`, and afterwards they have the plugin installed under its slug.

**Do you only want the plugin to be labeled differently in the UI?**
Set `displayName`, or update it if it is already set. Leave `name` as it is.

**Are you thinking of simply editing `name`?**
Don't. Existing users have the plugin installed under the old slug, and renaming it breaks their install with a `plugin-not-found` error.

**Is a rename genuinely unavoidable?**
Add an entry to the top-level `renames` map in `.claude-plugin/marketplace.json`. The old slug is the key and the new slug is the value:

```json
"renames": {
  "old-name": "new-name"
}
```

The Claude Code plugin loader reads this map. On a user's next sync, it transparently rewrites the old slug to the new one, so existing installs auto-migrate.

**The three outcomes side by side**

| Action | Result |
|---|---|
| Set or update `displayName` | The label in the UI changes |
| Change `name` alone | Existing installs break with `plugin-not-found` |
| Change `name` and add a `renames` entry | Existing installs migrate on the user's next sync |

The README of anthropics/claude-plugins-official reserves the third route for renames that cannot be avoided.